# Design Note: What the Owner Interview Changes

The Claude Cookbook vulnerability detection agent (April 22, 2026), written in Python on the Claude Agent SDK with `claude-opus-4-7`, splits threat modeling into a code-only draft and an owner interview. Comparing the two outputs of the sample run on `canary.c`, a C file parser with planted bugs, shows what each part supplied.

**From code.** Besides memory corruption in the parsers, the draft flagged `malloc` results that were never checked (a NULL-dereference denial of service), a `printf("%p", p)` call exposing a heap address useful for exploitation, an `argv[1]` path opened without validation so that symlinks and device nodes like `/dev/zero` are accepted, and input cut off silently at 4096 bytes.

**Left as questions.** The draft could not tell whether a wrapper checks files first and so might neutralize the memory bugs, whether anyone monitors crashes, whether the formats have a specification, or whether the binary is a test fixture or a customer-facing release, which bears on remediation priority and the disclosure path.

**From the owner.** The refined `THREAT_MODEL.md` stated in its system context that `canary` is not network-facing, that an attacker fully controls the input file, and that the process runs as the invoking user without a sandbox. Any memory-safety bug yielding control flow therefore gives code execution in that user's security context.

The assets table changed to match:

| asset | refined sensitivity |
| --- | --- |
| invoking user's account (home directory, SSH keys, browser profile, cloud tokens) | high, newly added |
| host integrity (crontab, `~/.bashrc`, `~/.config/systemd/user`) | high, newly added |
| input file contents | low as data; the primary attack vector |

The draft had listed the host execution context with unknown sensitivity, pending deployment details. Assessing a real codebase this way requires authorization.